**Q: What goes in a Claude API request to get web search and fetch with dynamic filtering?**

A: List the tool types `web_search_20260209` and `web_fetch_20260209` in the `tools` array, named `web_search` and `web_fetch`. With Claude Sonnet 4.6 and Opus 4.6, dynamic filtering (code-based filtering of results before they enter context) is then on by default. Anthropic's example from February 17, 2026 uses the model `claude-opus-4-6`:

```json
{
  "model": "claude-opus-4-6",
  "max_tokens": 4096,
  "tools": [
    {
      "type": "web_search_20260209",
      "name": "web_search"
    },
    {
      "type": "web_fetch_20260209",
      "name": "web_fetch"
    }
  ],
  "messages": [
    {
      "role": "user",
      "content": "Search for the current prices of AAPL and GOOGL, then calculate which has a better P/E ratio."
    }
  ]
}
```